A volunteer-run amateur football league pays two developers to maintain its fixtures site, and the treasurer would like a week of their Claude Code activity. One developer passes Monday's date, expecting everything from Monday onward, and receives Monday alone.

The parameter name misled him. The Claude Code Analytics API aggregates data daily, and `starting_at` selects the single day whose metrics come back. It is required and takes a UTC date in YYYY-MM-DD format, such as `starting_at=2025-09-08`. Covering several days means one request per date, each sent with Admin API credentials:

```bash
for day in 2025-09-08 2025-09-09 2025-09-10; do
  curl "https://api.anthropic.com/v1/organizations/usage_report/claude_code?starting_at=$day" \
    -H "anthropic-version: 2026-10-21" \
    -H "x-api-key: $ANTHROPIC_ADMIN_KEY"
done
```

Listing seven dates gives the treasurer the full week, and the developer combines the results himself.